# Where scheduled tasks run in Claude Desktop on 3P

A sleeping computer or a closed app can't run a scheduled prompt in Claude Desktop on third-party (3P), since scheduled tasks execute on the user's own device. Only a deployment with all sessions on a server and none on the device works differently, and there the server holds and runs the tasks. For local tasks, a user prepares the device in **Settings > Desktop app**. To prevent idle sleep while the app is open, they enable **Keep computer awake**, which doesn't cover a closed laptop lid. To have the app launch at device login, they enable **Run on startup**.